**Q: mTLS client key is passphrase-protected. Does Claude Desktop on 3P handle that?**

It does. When the private key for your gateway's TLS client certificate is encrypted, add `CLAUDE_CODE_CLIENT_KEY_PASSPHRASE` to Claude Code managed settings, in addition to the `CLAUDE_CODE_CLIENT_CERT` and `CLAUDE_CODE_CLIENT_KEY` paths in `env`. Sessions in Claude Desktop on third-party (3P) run on Claude Code, which reads the certificate and key from PEM files, so that's where the passphrase belongs. Be aware of the exposure: the managed settings hold the passphrase in plain text, and the device's users can read it.